A machine needs Python 3.12 or later, plus Node.js and npm for the CDK and infrastructure work, before a developer can work on this autonomous coding agent. Docker must be able to build with `--platform linux/arm64`, with Rosetta on Apple Silicon given as the alternative. Two command-line tools also have to be set up: `gh` authenticated to GitHub, and the AWS CLI configured with the `default` profile. These are the prerequisites for riv2025-long-horizon-coding-agent-demo, an Anthropic repository that is now archived.